A real-estate portal streams property descriptions from Claude and wants to log the number of output tokens for each listing after the text finishes. The developer has a loop of events but no finished response object to read the count from.

`MessageAccumulator` in the Claude PHP SDK produces that object. Create one with `forMessages()`, pass every event to `accumulate()`, confirm that the stream finished, and call `message()`:

```php
use Anthropic\Lib\Streaming\MessageAccumulator;

$stream = $client->messages->createStream(
    model: 'claude-opus-5-6',
    maxTokens: 64000,
    messages: [['role' => 'user', 'content' => 'Describe a two-bedroom flat near a park']],
);

$accumulator = MessageAccumulator::forMessages();
foreach ($stream as $event) {
    $accumulator->accumulate($event);
}
if (!$accumulator->isComplete()) {
    throw new RuntimeException('The stream ended early');
}

$message = $accumulator->message();
echo $message->usage->outputTokens, "\n";
```

The count that the portal wants to log is `$message->usage->outputTokens`. Named parameters on `createStream` require SDK v0.5.0 or later.